A systems integrator is preparing a proposal for a hotel group that has a Claude Enterprise organization. The proposal template puts an asterisk beside anything still in beta, and the hotel group's engineering director tends to strike out asterisked items. The draft, copied from an older proposal, still has an asterisk next to inference hooks.

That asterisk can come off. The Claude Platform release notes for October 20, 2026 reported that inference hooks were out of beta for Claude Enterprise organizations.

The integrator should keep the organization type in the wording, for example: "Inference hooks: out of beta for Claude Enterprise organizations since October 20, 2026." The announcement named only Claude Enterprise organizations, so the line should not be reused unchanged in a proposal for a client with a different kind of organization.